Readers of a page should be able to grasp its direct answer, evidence, exceptions and next steps. Rewriting a limited, supplied page section toward that goal, while keeping its nuance and avoiding AI-only ranking promises, is what the Claude marketplace listing for the AEO & AI Overview Optimizer plugin by Automations.app assigns to the `aio-answer-first-rewrite` skill.